**Orchestration mode is on, so every message I send spawns subagents, even a "thanks", right?**

No. In the Python orchestration mode example for the Claude API, expect `claude-opus-5-6` to handle trivial or conversational requests alone, with no fan-out to parallel subagents, even while the mode is active. The instruction comes from the mode reminder, the mid-conversation system message that tells the model the mode is on. The default fan-out applies to substantive requests, such as reviewing a repository for flaky tests. Those requests multiply token usage, because one of them can start many subagent conversations, so keep the mode for work that justifies the cost.